**Fine-grained token only reaching the personal MCP namespace**

If a fine-grained GitHub Personal Access Token logs in to the MCP Registry (in preview) but yields only your personal namespace, two settings are worth checking. One is the resource owner: such tokens belong to exactly one owner, which must be the organization receiving the server. The other is the permission that matches `read:org` on classic tokens, found under Organization permissions as Members with Read-only access.